An open-source contributor listed Haiku 4.5 as a backup model in his personal Claude Code settings. The repository he cloned listed Sonnet 5. He expected both to be tried during an outage, yet Haiku 4.5 never came up.

The `fallbackModel` setting, which names backups for an overloaded or unavailable primary model, behaves differently from most array settings in Claude Code: it does not merge across files. Whichever file has the highest precedence and defines the key supplies the entire chain. With `["claude-sonnet-5"]` in the project file and `["claude-haiku-4-5"]` in his user file, the chain is only `["claude-sonnet-5"]`.

To get both, the winning file has to list both:

```json
{
  "fallbackModel": ["claude-sonnet-5", "claude-haiku-4-5"]
}
```

Long lists gain nothing, because Claude Code keeps at most three distinct allowed models and ignores the rest.